**Organization webhook endpoint limit**

Organization webhook endpoints, the URLs where Anthropic sends events about a Claude API organization, are limited to 32 per organization. The feature is in beta, and the Admin API manages endpoints under `/v1/organizations/webhooks`. An endpoint whose `state` is `disabled` still counts toward the total, the same as one whose `state` is `enabled`.